**Q: Not a fan of piping curl into `sh`. What other ways exist to install the `ant` CLI for Claude Platform, and do they have prerequisites?**

You have two alternatives. On macOS, Homebrew installs it:

```bash
brew install anthropics/tap/ant
```

The other option is installing from source with `go install`, which requires Go 1.26.11 or later:

```bash
go install github.com/anthropics/anthropic-cli/v2/cmd/ant@latest
```

With the Go route, the binary lands in `$(go env GOPATH)/bin`. If that directory isn't on your `PATH` yet, add it:

```bash
export PATH="$PATH:$(go env GOPATH)/bin"
```

Either method installs the latest version, which is what signing in to a Claude Console organization with the `org:admin` scope requires.